**From future to page to items: the chain of types in async Java pagination**

Three steps separate an asynchronous list call from the individual Claude API message batches. The call produces a future, the future delivers a page, and the page's auto-pager pushes items to a subscriber across all pages. In the Anthropic Java SDK this reads:

```java
CompletableFuture<BatchListPageAsync> pageFuture = client.async().messages().batches().list();
pageFuture.thenAccept(page -> page.autoPager().subscribe(batch -> {
    System.out.println(batch);
}));
```

The object that `subscribe` is called on is a `com.anthropic.core.http.AsyncStreamResponse`.